**Q: I'm building a usage dashboard for a Zoom Video SDK app. What reporting endpoints are there?**

Five operations sit under the Video SDK Reports tag, according to `video-sdk-api.md`, the endpoint inventory in the rest-api skill of the partner-built Zoom plugin for Claude (repository anthropics/knowledge-work-plugins). Every one of them is a GET request under `/videosdk/report/`, relative to the base URL `https://api.zoom.us/v2`:

```
GET /videosdk/report/cloud_recording
GET /videosdk/report/daily
GET /videosdk/report/operationlogs
GET /videosdk/report/telephone
GET /videosdk/report/webhook_logs
```

They return, in that order, the cloud recording usage report, the daily usage report, the operation logs report, the telephone report and the webhook logs. Scope names are defined per operation, so check the Zoom API Hub page for each operation to get the exact scopes before implementing it.